**Forcepoint and the Claude Compliance API**

Forcepoint extends its solution for securely enabling AI to Claude Enterprise through Anthropic's Claude Compliance API. The integration ingests every conversation, file upload, piece of generated content, and user activity into a unified AI governance dashboard. Security teams can apply existing DLP (data loss prevention) and DSPM (data security posture management) policies across all Claude interactions, detecting sensitive data exposures, enforcing compliance, and maintaining a complete audit trail. Historical activity is backfilled the moment the Forcepoint connector is deployed.